For a handover document, the developer of a brewery's batch-notes assistant writes one line: "Everything in our bucket is encrypted twice." That's true for only part of the contents. The assistant's Claude Platform workspace uses customer-owned storage together with a customer-managed key (CMEK), the company-held key attached to the workspace, and the bucket has a separate key of its own. Which keys apply depends on the type of data:

* **Sealed Safety Data** has two layers. Anthropic encrypts the content under the customer-managed key before writing it to the bucket, and the storage service then encrypts the stored object under the bucket's key.
* **Transcripts and Safety Cases** have one layer, the bucket's key.

The corrected handover should list the two groups separately, so that whoever manages the keys next knows the customer-managed key doesn't encrypt Transcripts or Safety Cases in the bucket.